Deferral at soft freeze, the cutoff 2.5 months before a Model Context Protocol (MCP) specification release, leaves a proposal's status intact under SEP-3398 (accepted 2026-10-14). An accepted SEP that misses finalization remains Accepted and is tracked for a later release. One still awaiting a decision keeps its existing status and returns to the review queue. Being deferred does not by itself require a second acceptance vote, although a material redesign requires renewed review. The release date does not move to accommodate unfinished proposals.